Noah, a sales trainer, asked Claude to "turn these notes into a deck" and got a local file, though he wanted something in Google Slides. The wording caused it: a request for a generic "doc" or "deck" that doesn't name Google creates a local file. For live editing of Google files, he first turns on the Google Docs, Sheets, and Slides connectors by clicking the plus sign in the chat, hovering over "Connectors," and toggling them on. If a connector is off when he asks for an edit to a Google file, Claude prompts him to connect it and then continues with the request. Next he names the product, as in "make a Google Slides deck from these notes," or pastes a link to an existing Google Docs, Sheets, or Slides file.